Order matters in a rollback of self-hosted Claude Managed Agents to a release that has workload authorization grants (beta). The early work is setting `agent_identity.wag`, replacing each missing or changed `wag` credential and, if a restore happened, redoing post-backup deletions and access stops. Only with all of that finished does the operator put back the credential and authorization server hosts removed earlier from other settings, the `mcp` lists and `CMA_MCP__ALLOWED_HOSTNAMES`.